A meeting extraction result in the Claude Agent SDK email agent demo can arrive without a `date`, a `location` or an `agenda`, and the TypeScript handler has to allow for that. The string fields `title`, `date`, `time`, `duration`, `location` and `agenda` are optional, as is `attendees`, an array of strings. The single mandatory field is the boolean `isMeetingRequest`, set by `required: ["isMeetingRequest"]`. These rules make up the JSON Schema that the Meeting Request Extractor listener, a script triggered by incoming email, passes to `context.callAgent`.